**Which SDK version runs the Claude Academy FastMCP examples**

Developers who reproduce the code from the Claude Academy lesson on defining MCP tools in a project of their own need version 1 of the MCP Python SDK. That code starts with an import that does not work on version 2, where FastMCP became MCPServer:

```python
from mcp.server.fastmcp import FastMCP
```

The course's provided project already gets the right version during setup. In a self-made project, the way to stay below version 2 is to install `"mcp[cli]<2"`.